**Three response mistakes in connector file transfers**

Repeating a download URL anywhere other than its target, naming the same header twice, and sending an oversized response are mistakes to avoid in an MCP server that exchanges files with Claude through the experimental `io.modelcontextprotocol/files` extension. For size, keep file transfer responses comfortably below 1,000,000 bytes; the bytes stored at a target aren't counted. Search for these three whenever you see an error where your tool's result should be.